SDK model constants and third-party layers both need a version check during a move to Claude Sonnet 5.6. The model's constant becomes available after you update to the latest version of your SDK. A framework or gateway that adapts requests by model ID needs a release that recognizes `claude-sonnet-5-6`. A release that doesn't know the ID might send settings that Claude Sonnet 5.6 rejects.